No installed copies of the packages under review, and no working connection out of the machine: those were the starting conditions for agents hunting 130 planted defects in public Python code. Both conditions were established ahead of the first agent's work, the first by deleting the copies and the second by verifying that connections failed. Each agent then operated in that isolated virtual machine with shell and file tools supplied by the evaluation. This setup belongs to Anthropic's internal defect-search benchmark on Claude Managed Agents.